A careful solo practitioner hesitates to alter her assistant's privacy settings. She worries that an edit will be saved before she sees its consequences, or that one small tweak will drag her through dozens of setup questions again.

The `/privacy-legal:customize` skill, in the privacy-legal plugin of Anthropic's claude-for-legal repository, sets a fixed order for every change. It tells Claude to show the current value, ask for the new value, explain what changes downstream, confirm, and only then write it to the config.

One of its guardrails addresses her second worry: "One change at a time. Don't re-ask the whole interview." The interview is the plugin's cold-start setup. After writing the change, the skill has Claude close with "Done. Your next output will reflect the change" and ask whether there is anything else.